**Q: Hi! My script draws a chart and saves it as a PNG on my laptop. It isn't online anywhere. How do I get Claude to read it from Python?**

Send it inline as base64, a text encoding of the file's bytes. Open the file in `"rb"` mode, encode it with `base64.standard_b64encode`, and call `.decode("utf-8")` to get a string. That string becomes `data` in the image block's `source`, alongside `"media_type": "image/png"`. With the Claude API Python SDK:

```python
import base64
import anthropic

client = anthropic.Anthropic()
with open("chart.png", "rb") as f:
    image_data = base64.standard_b64encode(f.read()).decode("utf-8")

response = client.messages.create(
    model="claude-opus-5-6",
    max_tokens=16000,
    messages=[{"role": "user", "content": [
        {"type": "image", "source": {
            "type": "base64", "media_type": "image/png", "data": image_data}},
        {"type": "text", "text": "What's in this image?"},
    ]}],
)
```